Anthropic's Prompt Engineering Interactive Tutorial, Bedrock edition, has adopted the Amazon Open Source Code of Conduct, which is published at https://aws.github.io/code-of-conduct. Its contributing guidelines offer two routes to further information. One is the Code of Conduct FAQ at https://aws.github.io/code-of-conduct-faq. The other is the address opensource-codeofconduct@amazon.com, which takes any additional questions or comments.